**Q: One of our company MCP servers dropped out in the middle of my Code session. Can I just ask Claude to fix it, or do I have to do it by hand?**

You can ask Claude, provided you run Claude Desktop 20.24353.0 or later. In a Code session in Claude Desktop on 3P, Claude can act on the servers that your administrator lists in `managedMcpServers` in three ways: it can check which servers work, reconnect a server that failed, and turn a server on or off for you.

Whether Claude checks with you first depends on the permission mode. Outside **Auto mode** and bypass permissions mode, Claude asks you before it turns a server on or off.